Handing Workday Extend tasks from Claude Code to Workday's agent involves four pieces, each with its own job. Knowing when to delegate is covered by a skill. A local MCP server is started through `wdcli`, the Workday CLI. Whether Claude Code was opened in an Extend project is checked by a session start hook. Setup checks on `wdcli`, sign-in and the IDE extension come from the `/dev-agent-doctor` command. All four ship in the Workday Developer Agent plugin for Claude Code.